Marcus compares how one model handles a batch of coding tasks in Claude Code and records the results in a spreadsheet. On one task, a safety classifier flagged the request and Claude Code moved to another model automatically, which spoiled his one-model comparison.

That move is Claude Code's automatic model switch when a safety classifier flags a request. It is the behavior governed by the `switchModelsOnFlag` setting, and the environment variable `CLAUDE_CODE_DISABLE_REFUSAL_FALLBACK` turns it off when set to `1`.

For a single terminal session, he exports it before launching:

```bash
export CLAUDE_CODE_DISABLE_REFUSAL_FALLBACK=1
claude
```

To apply it on every launch, he can place it under the `env` key of `~/.claude/settings.json`:

```json
{
  "env": {
    "CLAUDE_CODE_DISABLE_REFUSAL_FALLBACK": "1"
  }
}
```

After that, a flagged request no longer triggers the automatic change of model.